**Web searches in long interactive Claude Code sessions**

A hard stop after 200 WebSearch calls used to apply to an interactive session in Claude Code. Version 2.1.290, dated October 5, 2026, replaced that ending with a budget that replenished as time passed, at 100 calls each hour. To choose a different hourly rate, or to switch refilling off by giving it 0, the variable to set is `CLAUDE_CODE_WEB_SEARCH_REFILLS_PER_HOUR`.